**Resuming another organization's conversation**

In Claude Code or the Claude Agent SDK, picking up a conversation from another organization can be refused with HTTP 403. The more general reason for that status in the Claude API is a key without permission for the requested resource, which you investigate by opening the Claude Console and examining organization access and workspace settings. The error type for 403 is `permission_error`.